The owner of a neighborhood bakery knows the feeling she wants for her spring promotion: warm light, pastries on a wooden counter, a short looping clip. She has no idea which AI model makes good video or how to steer one. With fal Agent, a creative agent from fal powered by Claude, she does not have to choose. fal's listing in the Claude Marketplace explains that users describe their creative goals in natural language and let the agent select models, coordinate generation, and iterate on results. So she writes what she wants in everyday sentences. fal Agent picks the models from those it can access, runs the generation, and works through further versions of the results.